A car-wash chain wants one screen that shows how its sites are doing. The developer types four words, gets a minimal page, and starts adding filters and charts by hand.

```text
Create an analytics dashboard
```

Nothing in those words asks for more than the minimum. With current Claude models, including Claude 4.6 and later models and Claude Haiku 4.5, anything beyond what the task strictly requires should be requested explicitly. Counting on the model to infer that wish from a vague prompt is the weaker approach. This version is more effective:

```text
Create an analytics dashboard. Include as many relevant features and interactions as possible. Go beyond the basics to create a fully-featured implementation.
```

The two added sentences state the wider scope directly, so Claude does not have to guess how ambitious the developer wants the result to be.